**Code review: a token rotation patch for a Managed Agents vault credential in Go**

The patch under review replaces the Slack tokens held in a Claude Managed Agents vault, the store for MCP server credentials, after a token refresh. Its author copied the pattern from the creation code and wrote this:

```go
// As submitted: incorrect
_, err = client.Beta.Vaults.Credentials.Update(ctx, vault.ID, anthropic.BetaVaultCredentialUpdateParams{
    Auth: anthropic.BetaVaultCredentialUpdateParamsAuthUnion{
        OfMCPOAuth: &anthropic.BetaManagedAgentsMCPOAuthUpdateParams{
            AccessToken: "xoxp-new-...",
        },
    },
})
```

**Comment 1: the positional ID is wrong.** `Credentials.New` takes the vault ID positionally, but `Credentials.Update` takes the credential's ID there. The vault moves into the params as `VaultID`.

**Comment 2: tokens need wrappers on update.** At creation, `BetaManagedAgentsMCPOAuthCreateParams` has `MCPServerURL`, a plain-string `AccessToken`, `ExpiresAt` and `Refresh`. The update type expects `anthropic.String(...)` around `AccessToken`. Only `ExpiresAt` looks alike in both, using `anthropic.Time(...)`.

**Comment 3: send the new expiry and refresh token too.** Be careful with the type. Creation uses `BetaManagedAgentsMCPOAuthRefreshParams`, where `TokenEndpoint`, `ClientID` and `RefreshToken` are unwrapped strings, `Scope` is wrapped (as in `anthropic.String("channels:read chat:write")`), and `TokenEndpointAuth` is set. Rotation uses `BetaManagedAgentsMCPOAuthRefreshUpdateParams` with a wrapped `RefreshToken`.

The corrected call in the Go SDK's `Beta` namespace:

```go
_, err = client.Beta.Vaults.Credentials.Update(ctx, credential.ID, anthropic.BetaVaultCredentialUpdateParams{
    VaultID: vault.ID,
    Auth: anthropic.BetaVaultCredentialUpdateParamsAuthUnion{
        OfMCPOAuth: &anthropic.BetaManagedAgentsMCPOAuthUpdateParams{
            AccessToken: anthropic.String("xoxp-new-..."),
            ExpiresAt:   anthropic.Time(time.Date(2026, time.May, 15, 0, 0, 0, 0, time.UTC)),
            Refresh: anthropic.BetaManagedAgentsMCPOAuthRefreshUpdateParams{
                RefreshToken: anthropic.String("xoxe-1-new-..."),
            },
        },
    },
})
if err != nil {
    panic(err)
}
```